**Why a write to your team's bucket gets blocked in auto mode**

Suppose Claude Code is in auto mode, where a classifier screens tool calls, and Claude tries to write to a team cloud bucket or push to your company's source-control org. With default settings the action is stopped, because out of the box nothing beyond the working directory and the current repository's configured remotes counts as trusted. To let such operations through, list those destinations in the `autoMode.environment` setting.